**Q: Users of our Claude API assistant stare at nothing before the first words appear, and some think it froze. What helps?**

Fill the silence. The options are streaming the response, using the thinking display, showing a status line, or playing a spoken holding phrase in a voice product. A different route is no thinking up front, though turning thinking off trades capability for speed.

As a group, these levers change how long the wait feels more than how long it is, so don't expect total task time to move much. Watch the thinking display in particular: a display setting can delay the first text. Time the arrival of that first text when you try one.